Where does the secret go? A developer connecting a warehouse-picking agent to the company's OAuth server has registered a client and received its ID, and is now hunting for a field to hold the matching password.

No such field exists in self-hosted Claude Managed Agents. For workload authorization grants, the server gets an agent's access token from the OAuth authorization servers listed in the file-only setting `agent_identity.wag.authorization_servers`. An entry there can carry `client_id`, the OAuth client ID. The client is authenticated by the agent identity signing key, the private key that signs agent tokens, so no client secret is involved. That key's location is set in exactly one of `key_file`, `key_secret` or `kms_key` under `agent_identity`.

`client_id` is optional and has no default. The developer adds it beside the required `issuer` and `urls` only because this authorization server needs a registered client.